Claude Duet (research preview) comes to the person, whereas the Claude app waits for someone to open a chat and work on something alongside Claude. Each morning, Claude Duet sends a short brief on the most important items in the person's email and calendar. During the day it keeps tabs on the apps the person has connected, and it sends a message when something needs attention.